**Q: I run both housing and immigration clinics. I can keep a separate legal-clinic guide for each and hand-edit them later, correct?**

Correct. In the legal-clinic plugin from Anthropic's claude-for-legal repository, a supervisor can have multiple guides, one per practice area. To change a guide, either edit its markdown file directly or re-run the command to revise a section:

```
/legal-clinic:build-guide
```

Student-facing skills read the guide before producing output. Students see your changes the next time they run a clinic command for that practice area, so an edit to the housing guide shows up when a student next runs a clinic command for housing work.